A more integrated data foundation is one element of an FY27–30 organizational strategy that also formally includes Claude. The organization behind that strategy has around 1,250 staff and a network whose sites each generate membership, attendance, financial and program data, which had been hard to compare across multiple databases. As Anthropic's customer case study reports, the strategy with Claude written into it belongs to YMCA South Australia.